The `url` field holds the address where Anthropic delivers events for an organization webhook endpoint (Claude API, beta). You set it when creating the endpoint with `POST /v1/organizations/webhooks` and can change it in an update. The value has to meet the endpoint field rules. A request whose `url` breaks them is rejected with a `400`, and the error message says what's wrong.